Output token management is one of six latency levers in the Claude Cookbook notebook "Latency Optimization on the Claude API". It concerns the tokens that the model generates, as opposed to the tokens sent to it. The notebook gives two techniques for it on the Claude API: write the prompt so that it asks for shorter answers, or use structured outputs. As with its other levers, the notebook tests this one on an eval that has an accuracy bar.